An engineering lead has been told to compare several AI models for her company's agents, and she wants tests that resemble real work instead of public leaderboards.

JAKALA's process, described in Anthropic's case study, is one template. The Milan data and AI company ran leading frontier models against representative workloads: documents and prompts running up to 200,000 tokens, multi-step agents that had to call JAKALA's internal APIs, and synthesis work where tone, factual accuracy, and auditability had to be right simultaneously. Each candidate was graded on four things: factual reliability, instruction-following across long agentic chains, latency and cost per task, and what the team called "safe failure." That last term meant whether the model would admit uncertainty rather than fabricate an answer. JAKALA chose Claude at the end of this evaluation.